**Choosing where to send a task that outgrew Haiku 5.5**

When a conversation on Claude Haiku 5.5 needs another model and you want the reasoning so far to count, pick a destination that reads its thinking blocks. Claude Sonnet 5.5, Sonnet 5.6, Opus 5.5, Opus 5.6, Fable 5.2, and Mythos 5.2 qualify, while Fable 5.1 and Mythos 5.1 don't. A conversation leaving Sonnet 5.5 has the same five other readers and the same two non-readers, and returning it to Haiku 5.5 drops Sonnet's reasoning. Preserved thinking defines these pairings.